A JSON serializer that writes unset properties as `null` can make the later turns of a Claude API message thread (beta) fail with a 400 error. On those turns, known as continue requests, the system prompt and tool definitions must be absent altogether, because the thread retains what the create request supplied. Prompt-caching breakpoints (`cache_control`) on them also go out on that first request alone. The rule applies to the two create-only fields, `system` and `tools`. Requests built by the SDK thread helper already leave them out.